**What a web_search domain filter will not accept**

An empty array, more than 64 items, an `https://` scheme and a port number all break the rules for search domain filtering in Claude Managed Agents. Write each item as a bare hostname such as "ads.example.com", optionally followed by a path, and leave the field out when there is nothing to filter. These rules cover both `allowed_domains` and `blocked_domains` on the `web_search` config. The web_fetch tool's fields of the same names are stricter, since they take no path. Create Agent is a beta endpoint needing `managed-agents-2026-04-01`.

```json
{"name": "web_search", "blocked_domains": ["ads.example.com"]}
```